A strategy consultant needs a slide that gathers the AI points scattered across his fintech assessment. He worries that an assistant will guess at the angle and produce something he has to throw away.

In Claude for PowerPoint, he can prevent that by adding one sentence to his request: after asking for the new slide, he tells Claude to ask questions as needed. That instruction makes Claude think before building. Instead of generating the slide immediately, Claude reads the existing content, considers what is missing, and comes back with clarifying questions, for example which AI-native players to feature, or how technical the slide should be relative to the rest of the deck. The consultant answers in the chat, and Claude then generates the slide with his input already factored in.